**Deciding whether more outcome evaluation is coming**

An application that follows a Claude Managed Agents session on Amazon Bedrock (beta) can tell from each verdict whether to expect another evaluation cycle. Exactly one of the five verdicts leads to another cycle, and it is given when the criteria are unmet: `needs_revision`. Evaluation is over when the verdict is `satisfied`, `max_iterations_reached`, `failed` or `interrupted`. The verdict is read from the `result` field of the `span.outcome_evaluation_end` event that closes each cycle.